Developers who want to tag a Managed Agents memory store on Amazon Bedrock with their own information can send key-value pairs when they create it through the Claude API beta. The limits are 16 pairs in total, 64 characters per key and 512 characters per value, and the values are strings. These pairs belong in the optional `metadata` body parameter of `POST /anthropic/v1/memory_stores`.